`comments_status` is a field of the Claude Compliance API's `SecurityPostureRetrieveResponse`, the object describing an organization's security controls and their results. The field says whether attestation comments were read. Its values include `"available"`, `"not_enabled"` and `"not_permitted"`, along with two others. The set is open: more values can be added, and a client that meets a value it does not know should read it as `unavailable`.